`ANTHROPIC_API_KEY`, `ANTHROPIC_AUTH_TOKEN` and an `ant auth login` profile are the three places from which the Anthropic C# SDK resolves credentials when a client is built with no options. The first two are environment variables, and the third is created by the `ant auth login` command.

```csharp
using Anthropic;

AnthropicClient client = new();
```

This form is preferred for local development against the Claude API, as the program contains no hardcoded key.